**Review comments on an Enterprise Frontier Safeguards rollout plan**

The plan under review sets up Enterprise Frontier Safeguards (EFS), Anthropic's beta Zero Data Retention offering, for a team on Claude Models on Google Cloud (Anthropic managed). Each quoted line comes from the plan.

*"Store the customer-managed key in AWS KMS alongside our other keys."* This doesn't match the platform. For EFS on Claude Models on Google Cloud (Anthropic managed), customer-managed encryption keys belong in Google Cloud KMS, and the bucket is a Google Cloud Storage bucket.

*"Register our in-house classifier with EFS so it screens traffic too."* Please remove this item. EFS does not let customers add classifiers. Traffic is checked by Anthropic's automated safety monitoring, which looks for patterns of misuse across many requests.

*"Reuse the EFS bucket for nightly application exports."* These need a different bucket. The only permitted write to an EFS bucket is your team's response files, and only when the bucket receives Safety Cases, the cases your own staff review. Everything else in it must stay untouched.

*"If costs need trimming, drop the bucket and keep EFS on."* That combination doesn't exist. EFS depends on customer-owned storage, and a workspace leaves EFS when it stops using that storage.

*"At decommissioning, wait out the retention period, then revoke Anthropic's access."* The order needs changing. Once you have stopped using the bucket, delete its storage destination if that is possible. Where it isn't, speak to your Anthropic account team before taking away Anthropic's access, even if all the data in the bucket has passed the retention period.